Black cell backgrounds result from `SOLID` shading in docx-js, which is why `ShadingType.CLEAR` is mandatory for the financial tables built by the S&P Global plugin's tear-sheet skill in Anthropic's anthropics/financial-services repository. The same table rules right-align numeric columns, pad cells by 80 DXA at the sides and 40 DXA above and below (360 DXA is a quarter inch), draw thin #CCCCCC borders, stripe body rows white and #F2F2F2, and put bold dark text on a #D6E4F0 header row.